# Decision guide: what goes in `.env` for a Claude Enterprise MCP tunnel

A Docker Compose install of a Claude Enterprise MCP tunnel reads four variables from a `.env` file in its deployment directory, which `mkdir -p mcp-tunnel/config && cd mcp-tunnel` creates. These questions settle their values.

**Is the tunnel new, or is this another install of an existing one?** `TUNNEL_ID` looks like `tnl_01...`, and `TUNNEL_DOMAIN` looks like `abc123.tunnel.anthropic.com`. A further install of a tunnel that already exists reuses that tunnel's ID and domain. In both cases, have an Owner in claude.ai check the two values against the tunnel's page, since a wrong domain goes undetected by the stack's setup component.

**Where do the images come from?** `PROXY_IMAGE` names the `tunnel-gateway` (proxy) image, and `TUNNEL_CLIENT_IMAGE` names the `tunnel-client` image.

| Situation | Image values |
| --- | --- |
| Anthropic's public registry | The two addresses below |
| Release copied to a private registry | The addresses of your copies |
| Images you built for a forward proxy | `<repository>@<digest>` for each image built, plus a registry sign-in on each host |

```bash
PROXY_IMAGE=us-docker.pkg.dev/anthropic-public-registry/images/tunnel-gateway@<gateway-digest>
TUNNEL_CLIENT_IMAGE=us-docker.pkg.dev/anthropic-public-registry/images/tunnel-client@<client-digest>
```

The private registry row applies to any install, first or later.

**Does this host already run a tunnel stack?** When an existing stack lives in a directory named `mcp-tunnel`, the new install needs a different install name. An identical name would replace the first stack's containers, and it can overwrite that stack's files as well.